**Q: We registered our Google Cloud KMS key with Anthropic. How do I make an Enterprise Frontier Safeguards workspace use it, and can I detach it if we change our minds?**

In the Claude Console, pick the key under **Encryption key** while configuring the workspace, ahead of saving or creating it. That selection encrypts the workspace's data with your customer-managed key on Claude Models on Google Cloud (Anthropic managed). You can't detach it later, because attaching a key is permanent. Read up on the limitations of customer-managed keys before you commit. The step is optional for Enterprise Frontier Safeguards (EFS, in beta): a workspace with no key of yours uses an Anthropic-managed key.